**Q: We run Claude Code sessions in a self-hosted environment. Can OTel data tell me which runner handled a session and where it was kicked off?**

Yes, on recent enough versions. From Claude Code v2.1.341, the OpenTelemetry export for self-hosted sessions carries two identifiers. `ccr.environment.id` is the environment ID, such as `ccpool_...`, and it is included when available. `ccr.runner.id` is the ID of the self-hosted runner running the session. It is controlled by `OTEL_METRICS_INCLUDE_SESSION_ID`, which defaults to true.

The origin of the session needs v2.1.345 or later. That version adds `client.platform` on self-hosted sessions, which reports where the session was started from, with values such as `web_claude_ai`, `scheduled_trigger` or `unknown`.